# Questions and answers: what partners built on Claude Opus for security

**How did Anthropic sort the partner work?**
Its May 21, 2026 article used three areas. Wiz, Palo Alto Networks, and CrowdStrike test offensively at scale. Accenture, TrendAI, and Deloitte work on closing the gap between finding and fixing vulnerabilities. PwC deploys governed AI into production.

**What does an offensive product look like?**
Wiz Red Agent is an AI-powered attacker that uses Claude Opus to reason like a human penetration tester across production web applications and APIs. By analyzing application logic, chaining steps, and adapting to real-time server responses, it surfaces logic-driven flaws that traditional scanners miss.

**What about the fixing side?**
In Accenture's agentic platform Cyber.AI, Claude Opus reasons across one operational model that links assets, identities, threats, and controls. Detection, prioritization, and remediation run in a continuous loop.

**Which problems does PwC address?**
Claude Native Cybersecurity targets two that CISOs (chief information security officers) raise together: getting AI safely into production and modernizing the cyber function. Secure AI Adoption takes enterprises from sandbox to production in weeks rather than quarters, supplying deployment, governance, and audit evidence for the CISO and CRO. Scaled Frontier Defense integrates Opus-powered agentic reasoning into existing vulnerability management, detection, security engineering, and GRC (governance, risk, and compliance) workflows, enabling autonomous execution within defined guardrails and auditability.

**What do these offerings share?**
Anthropic said they all rest on the same Claude Opus capability: reasoning about code, understanding which exposures translate into real-world risk, and sustaining long agentic workflows.

**Were more on the way?**
Yes. As of that date BCG, Infosys, and SentinelOne were also building defensive cyber offerings on Claude Opus.